**Questions about access and deletion on Claude Platform**

*Which credentials can a Rust service use?*
The Anthropic Rust SDK, in public beta, authenticates with an API key, with Workload Identity Federation, or with an `ant` CLI profile. Its supported platforms also include Microsoft Foundry, Amazon Bedrock, Claude Platform on AWS, and both the Anthropic managed and Google managed versions of Claude Models on Google Cloud.

*Can code in a Claude Managed Agents sandbox call the Claude API with any valid key?*
Not in a cloud sandbox with `limited` network access. The Claude API started rejecting more calls from these sandboxes on December 15, 2026. A call that uses another organization's API key or token is one example. Because the errors roll out to sandboxes in stages, a call that works today is not proof that it will keep working.

*Can my company offer Enterprise Frontier Safeguards (EFS) to its customers?*
Yes, if the company is approved and the customers are eligible. The option opened on December 17, 2026, and offering EFS is in beta.

*What else disappears when the Compliance API deletes a project?*
For projects in the new projects experience, the Compliance API has been able to delete the project and its files since December 11, 2026. The project's remote sessions are deleted along with it, and chats that continue in those sessions can be affected. Export what you must keep before sending the delete request.